**Finding papers by meaning, by keyword or by citation**

Someone who can state a research interest in a sentence can let semantic search return papers that fit what the sentence means. Someone who prefers explicit terms can combine keywords with Boolean operators. Starting from a known paper is a third route: tracing the works that cite it and the work it builds on. Claude can take all three routes through the OpenAlex connector, which draws on OpenAlex's open scholarly index.